**Should my Claude API code expect fallback to fire whenever the answer amounts to "no"?**

No, there are different kinds of decline. A classifier refusal happens when a safety check on the request or response declines it; `stop_reason` is `refusal` and `stop_details` explains it. An answer that declines in ordinary text is a different kind, and it doesn't trigger fallback, the retry of a request on another model. This Python SDK check, where `response` comes from `client.messages.create`, detects only the classifier kind:

```python
if response.stop_reason == "refusal":
    details = response.stop_details
    explanation = details.explanation if details else None
    print(explanation or "This request was declined.")
```

A decline written as normal text doesn't enter that branch, and it reaches your user like any other answer.